An airline's gateway decrypts every outgoing connection, holds messages for scanning, and caps their size. A developer connecting Claude to crew-scheduling tools needs to give the network team exact settings for this setup.

In MCP tunnels for Claude Enterprise, the tunnel client (`tunnel-client`) connects over WebSocket to `elm.relay.anthropic.com` and `maple.relay.anthropic.com`, and all calls share the connection. When a TLS-intercepting forward proxy inspects all connections, it must do four things for those two hostnames:

- Allow the WebSocket upgrade over HTTP/1.1.
- Pass the `Authorization` and `X-Relay-*` headers unchanged.
- Allow binary messages of up to 128 KiB.
- Forward each binary message, ping and pong with no added delay.

For the airline, this means turning off the hold-for-scanning delay on these hostnames and confirming that the message size cap admits 128 KiB binary messages.